`temperature`, in the OpenAI SDK compatibility layer for the Claude API, ranges from 0 to 1 inclusive. A value greater than 1 is capped at 1. Claude 4.7 and later models and Claude Mythos Preview are stricter: on them, any `temperature` below 1 returns a 400 error, so the field should be omitted from requests to those models.